**Case note: what one failed eval case revealed about a prompt**

In Claude Academy's Introduction to Evals demo, recorded in August 2026, the fictional consultancy Meridian tested a prompt that extracts fields from project reports. Claude Haiku 4.5 scored 84% on 50 cases. That figure alone could not assign blame to the model or the prompt, so Meridian read the failures. Results will differ on newer models.

Case r045 was a report with no risk section, so the expected `top_risk` was `null`. Of a permit, the report said: "the team does not anticipate any issues with the renewal." Haiku 4.5 returned: "County permit renewal window opens next quarter and could impact project continuity if not completed timely." It named a risk in 5 of the 10 reports that had no risk section.

The fault lay in the wording. The prompt's line for `top_risk` closed with "or null", so `null` was legal, but nothing told the model which reports called for it. An answer of this kind, which the document doesn't support, is a hallucination.

Two evidence-based remedies apply at different moments. Quoting before answering makes the model find the supporting sentence first, and r045 has no sentence that shows a risk. Citing back to the document works after the answer: the model looks for a quote behind each claim and withdraws any claim it can't support, so that a person can verify whatever is left. Meridian chose the quote-first approach, together with an explicit statement of when to return `null`, and none of the five unsupported answers came back on the rerun.